**To keep things simple, I'd like one folder for both browser downloads and uploads. Any downside?**

Yes, keep them apart. The optional `file_upload` member of the browser use tool (`browser_toolset_20260801`) should accept files only from a dedicated, allowlisted upload directory that holds nothing but files meant for the task. The browser's download directory must not serve as that directory.

Pages can cause the browser to download files, and pages are untrusted. If both roles share a folder, every file that a page causes to be downloaded becomes uploadable, so a site gets influence over what your allowlist contains. Point downloads at one location and reserve a different one for the files Claude is permitted to upload.